1Password for Claude, a beta for Claude Desktop on macOS, is off by default for Team and Enterprise organizations. An Owner or Primary Owner enables it by signing in to Claude, opening **Organization settings > Claude in Chrome**, toggling on **Enable for your team** if it is not already on, and then toggling on **Password managers**.